**A scan result that vanished entirely**

An application security lead remembers an issue that Claude Security flagged in a payments service, but it has disappeared from the scan project altogether. She suspects someone removed it. The Compliance API can confirm this: `GET /v1/compliance/activities` records a `claude_security_finding_deleted` activity when a user permanently deletes a Claude Security finding.

```
GET /v1/compliance/activities?activity_types[]=claude_security_finding_deleted
```

The record gives `finding_id`, such as "find_...", for the removed finding, and `scan_project_id`, such as "spj_...", for the scan project it belonged to. The `actor` object identifies who acted. An optional `access_via` field may also appear, with one of the values "member", "organization_admin", "organization_capability", "organization_share", "owner" or "unspecified", or null. Her query should not depend on that field being filled.